A `// @ts-expect-error` comment lets you include an undocumented request parameter in a call made with the Anthropic TypeScript SDK. Place it on the parameter that the SDK's types don't declare, so TypeScript accepts that line. At runtime the library doesn't validate that the request matches the type, which is why the technique works. Here `baz` stands for the undocumented parameter:

```typescript
client.messages.create({
  // ...
  // @ts-expect-error baz is not yet public
  baz: "undocumented option"
});
```